SCIM provisioning is a directory sync option for SSO organizations, offered only on the Claude Enterprise plan. With SCIM directory sync enabled, members assigned to the Anthropic app in the Identity Provider are provisioned automatically, up to the total number of seats on the plan. Where the plan has multiple seat types, they are distributed from highest to lowest available, while single-seat Enterprise plans give all users the Enterprise seat. Removing someone from the Identity Provider automatically removes them from Claude.